**High `stddev` in an Agent Skill benchmark**

`stddev`, the standard deviation recorded in an Agent Skill's `benchmark.json`, runs high when the same eval (test case) passes on some runs and fails on others. It is only meaningful when each eval has been run multiple times. A high value has two possible causes: the eval may be flaky, meaning sensitive to model randomness, or the skill's instructions may be ambiguous enough that the model interprets them differently each time. Reduce the ambiguity by adding examples or more specific guidance to the skill.